**Seven OAuth scopes for the Zoom MCP server**

Seven OAuth scopes are currently advertised for the Zoom MCP server, according to the partner-built Zoom plugin for Claude. Two begin with `meeting` (`meeting:read:assets` and `meeting:read:search`), two with `cloud_recording` (`cloud_recording:read:content` and `cloud_recording:read:list_user_recordings`), two with `docs` (`docs:write:import` and `docs:read:export`), and one with `ai_companion` (`ai_companion:read:search`). Zoom's hosted Model Context Protocol (MCP) surfaces publish such supported scopes through a mechanism called OAuth protected-resource metadata.